**I only have edit rights in one namespace. Can I install self-hosted Claude Managed Agents on Kubernetes with that, and what else should I line up?**

That won't be enough. The install creates namespaces, Roles, and a ClusterRoleBinding, so it takes cluster-admin rights or the equivalent.

Beyond permissions and the cluster itself, arrange these:

- PostgreSQL 16 or later, reachable from the cluster.
- A registry that the cluster can pull from, for images you build yourself.
- A Claude API key, which the server uses for model calls. A different inference provider is also possible.
- On your own machine: `helm`, `kubectl`, `docker buildx`, `openssl`, and the `ant` CLI.

Extract the release archive after downloading it, and run every install command from its top directory.